Tool runner support covers seven Claude SDKs: Python, TypeScript, C#, Go, Java, PHP and Ruby. Rust is not on that list. The tool runner is a beta helper that executes tools when Claude calls them, drives the request/response cycle and keeps track of conversation state. Since the Rust SDK lacks it, a Rust application implements tool use with the manual loop, where the application itself handles tool calls, tool results and the conversation.